# Questions and answers on preparing a slash command for other people

The answers here come from the marketplace-considerations reference in the command-development skill of the plugin-dev plugin, which lives in the anthropics/claude-plugins-official repository. That reference concerns Claude Code slash commands designed for distribution through marketplaces.

**How does an author keep a command's name from clashing with another plugin's command?**
The advice is to namespace it. A name can carry a plugin prefix (`/plugin-command`), a category (`/category-command`) or a verb-noun form (`/verb-noun`). The template settles on the plugin-name prefix, reasoning that it shows ownership most clearly and is the least likely to conflict.

**What should happen when a user supplies no options?**
Sensible defaults should apply. The smart-defaults template writes them with shell default expansion:

```markdown
- Format: ${FORMAT:-json}  # Defaults to json
- Output: ${OUTPUT:-stdout}  # Defaults to stdout
- Verbose: ${VERBOSE:-false}  # Defaults to false
```

**Can a user change those defaults?**
Yes, and the template offers two routes. One is to pass arguments, as in `/command --format yaml --output file.txt --verbose`. The other is to set values such as `format: yaml`, `output: custom.txt` and `verbose: true` in the YAML frontmatter of `.claude/plugin-name.local.md`.

**How can a command show what it does?**
The reference recommends a compelling demonstration made of an invocation that the user can try immediately, a list of benefits headed "What you'll get", and sample output. Its illustration is a made-up `/analyze-code` command, invoked as `/analyze-code src/ --security`, whose sample security report groups findings into critical issues and warnings and ends with recommendations.